Writing the architecture notes for a ferry company's passenger-announcement drafter, an engineer types: "We send a fixed model name, `claude-sonnet-5`, so everything on Anthropic's side is frozen." A colleague asks what "everything" includes.

The fixed ID covers the model weights. For the lifetime of `claude-sonnet-5`, the underlying Claude Sonnet 5 model stays constant on the Claude API. The weights are run by serving infrastructure, however, and that part can change over time. It includes components such as:

- the request router
- safety classifiers
- sampling logic

A pinned ID does not lock any of these. An update to them occasionally shows up as a minor difference in observable behavior even though the ID and weights are the same as before. The engineer rewrites the line to say that the weights are pinned and the serving infrastructure is not.